Applications that rewrite earlier turns before resending a conversation should note which Claude model they call. With Claude Fable 5.2, Mythos 5.2, Opus 5.6 or Sonnet 5.6, the account making the call does not change anything: all accounts are subject to enforcement on edited history. This is the history-editing enforcement connected with thinking block binding, whose beta controls are `thinking.block_binding` and `input_transformations`.